A research software engineer, Tobias, has worked on the same simulation code for months, and the notes that Claude Code keeps between sessions have piled up. Some describe a build process he has since replaced. He would also like to choose the folder where those notes are stored.

Two consecutive releases addressed these points. Claude Code 2.1.74 added the `autoMemoryDirectory` setting, which configures a custom directory for auto-memory storage, so Tobias can point it at the folder he prefers.

Claude Code 2.1.75 then added last-modified timestamps to memory files. The purpose of the timestamps is to help Claude reason about which memories are fresh and which are stale. For Tobias, a memory file about the retired build process, untouched for months, carries an old last-modified time, while a file updated last week carries a recent one.